During a code review for a sports-statistics chatbot, a new hire notices that three services refer to Claude models with strings that look different from one another. She asks whether a given string is a nickname for a model or names one fixed version, and nobody on the team can say for sure.

Claude Platform has a documentation page for this question. "Model IDs and versioning" explains how model IDs, aliases, and pinned snapshots work, and it lives at https://platform.claude.com/docs/en/about-claude/models/model-ids-and-versions.

Some differences between strings come from the platform instead. Claude Opus 5.6 is `claude-opus-5-6` on the Claude API, Microsoft Foundry, Claude Platform on AWS, and Claude Models on Google Cloud, but `global.anthropic.claude-opus-5-6` on Amazon Bedrock (bedrock-runtime). The team records each service's platform, then uses the versioning page to classify the remaining strings.